An alert keeps waking the on-call developer of a snowplow dispatch assistant. It fires whenever a Claude API reply in the lookup loop arrives with no reasoning in it, because she took that as a sign of a broken configuration. The replies themselves look fine.

With adaptive thinking, a missing thinking block is normal. In Anthropic's inventory agent tutorial on `claude-opus-5-6`, the thinking block, which holds Claude's reasoning, comes first when the response has one, and Claude can skip it when the next step is obvious. The alert should go, and the Python code should branch on each block's type without expecting thinking:

```python
for block in response.content:
    match block.type:
        case "thinking" if block.thinking:
            print(f"[thinking] {block.thinking}")
        case "tool_use":
            print(f"[tool_use] {block.input['id']}")
        case "text":
            print(f"[text] {block.text}")
```

A response that opens with `text` or `tool_use` passes through this loop with no special handling.